A backend developer at a publishing company is building an internal dashboard. One button detaches a workspace from a federation rule, and she needs to know what comes back from the call so that she can parse it and show a confirmation message.

That button calls Remove Federation Rule Workspace in the Claude API, at `DELETE /v1/organizations/federation_rules/{federation_rule_id}/workspaces/{workspace_id}`. The endpoint returns a `WorkspaceRemoveResponse` object with three fields.

The `type` field is `"federation_rule_workspace_deleted"`, which is also its default value. The `federation_rule_id` field is a string holding the tagged ID of the federation rule. The `workspace_id` field is a string holding the tagged ID of the workspace named in the delete request.

For her confirmation message, she can read the two IDs to display which rule and which workspace the request concerned.